**Q: I've got a handful of Zoom Video SDK calls (create, init, join, start video) and honestly I've been shuffling them around until something works. Is there an official-ish sequence?**

The Video SDK forum-questions reference in the Zoom plugin, from Anthropic's knowledge-work-plugins repository, gives a required order. It notes that developers frequently call these APIs out of order and calls that a very common bug. The sequence is:

```js
client = ZoomVideo.createClient()
await client.init(...)
await client.join(...)
stream = client.getMediaStream() // only after join
await stream.startVideo()        // and/or: await stream.startAudio()
```

Create the client first, initialize it, and join the session. Only then get the media stream, and use that stream to start video or audio. The `init`, `join`, `startVideo` and `startAudio` calls are awaited.